A QA engineer, Henrik, is writing tests for a service that revokes unanswered invitations to his company's Anthropic organization. He wants one fixed value in the reply that his assertion can compare against, because the ID changes on every run.

The service uses the Claude API's Delete Invite endpoint, `DELETE /v1/organizations/invites/{invite_id}`, which belongs to the beta organization endpoints and deletes a pending invite. Its response includes a field named `type`, which states the deleted object type. For Invites, that value is always `"invite_deleted"`, so it does not vary from one invite to the next.

```json
{
  "id": "invite_015gWxCN9Hfg2QhZwTK7Mdeu",
  "invite_id": "invite_015gWxCN9Hfg2QhZwTK7Mdeu",
  "type": "invite_deleted"
}
```

Henrik's test checks that `type` equals `"invite_deleted"` exactly, then separately confirms that `invite_id` matches the ID his test sent.